**The four protections the MCP specification requires**

The MCP specification requires four protections of every MCP server, and they should be in place before real users connect. A room booking server for Claude illustrates each one:

1. Validate inputs: an hour of 99 should be rejected.
2. Control access: only people allowed to book rooms should be able to book them.
3. Rate limit tool calls: a single caller shouldn't be able to book every room.
4. Sanitize outputs: a room name from the API shouldn't be able to pass instructions to Claude.